Nomvula is writing a Model Context Protocol (MCP) client for a newsroom dashboard. To notice changes on the server, she re-fetches everything on a timer, which wastes calls and still lags behind. She wants the server to tell her when something changes, even while she has no other request in flight.

In the MCP 2026-07-28 specification, the client does this by sending a `subscriptions/listen` request, typed as `SubscriptionsListenRequest`. It opens a long-lived channel for receiving notifications outside the context of a specific request.

The client chooses what arrives. In `params.notifications` Nomvula opts in to notification types, for example `"toolsListChanged": true`, and the server MUST NOT send types that she has not explicitly requested. She should not wait for a quick result: the server sends one only when it tears the subscription down gracefully, and an abrupt transport close carries no response.